Support for Claude Models on Google Cloud (Anthropic managed) comes from two providers, each with its own territory. Google Cloud Support takes matters that concern the Google Cloud account, access, and billing. Anthropic Support takes matters that concern Claude itself, a category that includes the models, API errors, and rate limits. This division matches how the product works: Anthropic runs the Claude API, and customers reach it through a Google Cloud project, with Google Cloud handling access and billing.